**Q: Need details for many Zoom users. Loop over the IDs, or is there something cheaper?**

Use a list endpoint with pagination. Under "Batch Operations", the rate-limits reference in the Zoom plugin (Anthropic's knowledge-work-plugins repository) compares the two approaches by call count. Calling `getUser` once per ID costs N API calls for N users, while `listUsers({ page_size: 300 })` fetches a batch of users in 1 API call. The advice is general: prefer paginated list endpoints over individual fetches.

```javascript
// DON'T: Fetch users one by one
for (const userId of userIds) {
  const user = await getUser(userId);  // N API calls
}

// DO: Fetch users in batches
const users = await listUsers({ page_size: 300 });  // 1 API call
```